About ten minutes, a few questions and a handful of recently approved agreements are what a new user of the commercial-legal plugin in anthropics/claude-for-legal is told to expect. The agreements are requested so the team's positions can be seen "in the wild, not just in theory." The stated goal is to learn, before reviewing anything, how this particular team works: its playbook, its escalation rules and its deal breakers, instead of generic best practices. All of this is set out in the opening script of the plugin's cold-start interview.